Port 5199 on localhost is where the todo app from phase 3 of Anthropic's "How We Claude Code" workshop appears once its dependencies are installed and the dev command is started, with the dashboard at the `/verify` path. A headless run of the whole verification matrix uses vitest and jsdom, and type checking has a command of its own. These commands belong to the Verifiable React sample in anthropics/cwc-workshops:

```sh
cd phase-3-verify
bun install
bun run dev          # app on http://localhost:5199, dashboard at /verify
bun run verify       # run the verification matrix headlessly
bun run typecheck
```